**Q: The TRES rollup rule mutation uses an uppercase `subtxType`, so I should filter sub-transactions by type in uppercase as well, shouldn't I?**

No, the casing is the opposite. When you query `subTransaction` in TRES Finance, the type filter takes lowercase values such as `"gas"` or `"reward"`. The filter comes in two forms, `type: String` and `type_In: [String]`, and its values are FinancialAction types. The UPPERCASE form belongs only to the mutation's `subtxType` enum, the optional field that narrows a rollup rule to a sub-transaction type. The tres-rollup-rules skill in the TRES Finance plugin for Claude Code calls out this mismatch in its filter reference. It also notes that `groupBy: ["type"]` works, which splits aggregated results by type.